**Q: What kind of person is Anthropic looking for as a Claude Community Ambassador?**

Anthropic describes three profiles for the Claude Community Ambassadors program. Community builders bring people together: they organize meetups, lead local groups, or have a visible presence on Discord, Reddit or X. Technical users have hands-on experience with Claude Code or Claude Cowork and can help others get started and go deeper. Claude advocates are excited about Claude and about Anthropic's mission; they help other people learn and give honest feedback. Anthropic encourages people who are already active in their community and want to go further with its support to apply.